At least 25 and as many as 35 charts are expected for an equity research initiation report built with Anthropic's financial-services repository. Each one is saved as a PNG or JPG at 300 DPI, and low-resolution placeholders or otherwise low-quality images are not accepted in their place. The detailed procedure for making them lives in `references/task4-chart-generation.md`. That file is loaded by Task 4 (Chart Generation) of the initiating-coverage skill, the fourth of its five separately requested tasks.